Effort levels for Claude number five: `low`, `medium`, `high`, `xhigh` and `max`. Support varies, so in the beta Claude for Foundation Models Swift package each `ClaudeModel` (the value identifying a model) declares which levels its model takes. For some models the answer is none, as they don't accept effort at all. When a request carries no effort, the Claude API applies the model's default level, and that default is not the same for every model.